# Forum thread: "My report tool is slow and the Claude API agent just waits"

**Question.** My Claude API agent has a user-defined tool, `build_sales_report`, that takes a long time to finish. The conversation sits idle until it returns. Can Claude start the job itself and carry on?

**Answer.** Claude can't start it, because the model never executes a tool. It emits a structured request, and either your code or Anthropic's servers perform the operation. For a tool you defined, your code does the work, and your report generator's implementation is never even sent to Claude. The model sees the schema you provided and whatever result you return.

That explains the wait. Every client tool call is a round trip that your application drives. The response contains a `tool_use` block with the tool name and a JSON object of arguments. You run the operation, then send a new request made up of:

1. the original messages,
2. the assistant's response that asked for the tool,
3. a user message holding the `tool_result` block with the output.

In the standard flow the output is part of item 3, so the request can't go out until the report is done.

The optional feature aimed at this case is async tools, which are meant for slow user-defined tools. Your application answers the call with a `tool_result` block before the tool finishes, then sends the tool's output later.

**Follow-up.** Can I keep my existing loop untouched?

**Answer.** No. The canonical loop runs tools and continues the conversation while `stop_reason` is `"tool_use"`, and adopting async tools means changing that loop. Async handling is optional, so an agent with no slow tools can stay on the canonical version.